**No opt-in for unprompted MCP sampling under SEP-2260**

A server author on the Model Context Protocol (MCP) who wants to start sampling from a background task gets no capability from SEP-2260 that would permit it. The proposal, dated 2026-02-16, ties sampling, elicitation and roots requests to a client request such as `tools/call`, and says servers relying on standalone requests need alternative designs. An opt-in was discussed and turned down; the name floated for it was `sampling.standalone`. This reflects the design as accepted at Final status, which does not track protocol changes made afterward.